"Rate Limit - Input Tokens" and "Rate Limit - Output Tokens" are the two rate limit charts on the Usage page of the Claude Console. The input chart shows three metrics: the hourly maximum of uncached input tokens per minute, the current input tokens per minute rate limit, and the cache rate, meaning the percentage of input tokens read from the cache. The output chart shows two: the hourly maximum of output tokens per minute and the current output tokens per minute rate limit.